**Q: Help! Some of our people on Claude for Government say the Code tab in Claude Desktop tells them the app is too old, but they can still chat fine. What version do they need?**

They need Claude Desktop version 3.1623.4 or later. Claude for Government release 2026.11.17.1 made that the minimum for the Code tab, as a breaking change. On an older version, members see **This version of Claude Desktop is too old for the Code tab** until they update the app. Chat and Cowork weren't affected by the change, which is why those members can keep chatting on the older version. Updating Claude Desktop on their computers to 3.1623.4 or later clears the message.